Grace handles engineering budgets at a media company. The team now has models weighing in on pull requests before approval, and she needs to know where that spending lands and what unit drives it.

The feature is Claude Approvals, in public beta for organizations on Team and Enterprise plans. Its classifiers answer questions about a change so that approval rules can depend on the answers. A classifier run that calls a model is billed by tokens to the organization's usage credits.

Two classifiers come with Claude Approvals, and they're billed differently. `claude/diff` is billed for each answer that calls a model. `claude/code_review` is billed as Code Review. A custom classifier that the team defines itself, named `repo/<name>`, is billed for each run. Grace can check which of these names appear in the team's `.claude/approvals.yml` to see which charges to expect.